**The pa, pci and tpm tools of the MSCI Connector**

The MSCI Connector for Claude includes seven tools whose names contain `pa`, `pci` or `tpm`:

- `get_pa_help`
- `get_pci_user_profiles`
- `get_pci_analysis_context`
- `get_pci_measure_detail`
- `get_tpm_logins`
- `get_tpm_context`
- `get_tpm_transparency_analysis`

Every one of these names begins with `get`. The `pa` group has a single tool, while the `pci` and `tpm` groups have three each. They are among the 24 tools shown on the connector's Claude marketplace page.